**`claude agents` lists subagents and exits**

`claude agents` normally opens agent view, Claude Code's research-preview screen for background sessions. If it prints a count followed by the configured subagents and then exits, agent view is unavailable in that environment. Install the latest version first:

```bash
claude update
```

Should agent view still not open afterward, check whether the `disableAgentView` setting or the `CLAUDE_CODE_DISABLE_AGENT_VIEW` environment variable has turned it off.